# Worked Example: Guarding a Deploy Command in a Claude Code Plugin

The plugin-dev plugin's command-development reference (`plugin-features-reference.md`, anthropics/claude-plugins-official) shows two ways to guard a deployment slash command. In these command files, `$1` and `$2` are positional arguments and `` !`...` `` executes bash.

**Guard one: were both arguments given?**

```markdown
---
description: Create deployment with version
argument-hint: [environment] [version]
---

Validate inputs: !`test -n "$1" -a -n "$2" && echo "OK" || echo "MISSING"`

$IF($1 AND $2,
  Deploy version $2 to $1 environment,
  ERROR: Both environment and version required. Usage: /deploy [env] [version]
)
```

With both values present, the shell line prints `OK` and the prompt's `$IF` block calls for the deployment. With either one empty, it prints `MISSING`, and the error branch supplies a usage line that shows the correct invocation.

**Guard two: is the environment allowed?**

```markdown
---
description: Deploy to environment with validation
argument-hint: [environment]
---

Validate environment: !`echo "$1" | grep -E "^(dev|staging|prod)$" || echo "INVALID"`

$IF($1 in [dev, staging, prod],
  Deploy to $1 environment using validated configuration,
  ERROR: Invalid environment '$1'. Must be one of: dev, staging, prod
)
```

An argument of `staging` matches the pattern, so deployment is the branch that applies. Any value outside `dev`, `staging` and `prod` yields `INVALID`, and the error reports the bad environment together with the three permitted names.

**Testing the guards.** The reference's best practices say that commands should be tested across installations, which involves verifying that paths work everywhere, testing different arguments and validating error cases. For these two commands, the error cases are a missing argument and an environment that is not on the list.

**Keeping scope tight.** The same best practices ask for one clear purpose per command. Complex logic should be delegated to scripts, and multi-step workflows should use agents.